# Test plan for a programmatic tool calling client

Use these cases to verify an integration before release. They apply to programmatic tool calling, in which Claude's code calls your tools from a code execution container. The feature is stable on the Claude API, Claude Platform on AWS, Claude Models on Google Cloud (Anthropic managed) and Microsoft Foundry (hosted on Anthropic), with code execution version `code_execution_20260120` or later.

**1. Pause detection.** Feed the client a response with `stop_reason: "tool_use"` and a `tool_use` block whose `caller` names a code execution version. It should treat the code as paused. This Python helper works on the response JSON:

```python
def pending_calls(body):
    if body["stop_reason"] != "tool_use":
        return []
    return [
        block for block in body["content"]
        if block["type"] == "tool_use"
        and block["caller"]["type"] == "code_execution_20260120"
    ]
```

Add a fixture with `"caller": {"type": "direct"}`, because `allowed_callers` doesn't block direct calls.

**2. Container forwarded.** Assert that the continuation request includes the paused response's `container` ID. Without it, the API rejects a request that has programmatic calls pending.

**3. Tools unchanged.** Assert that `tools` equals the first request's array. Paused code needs the code execution tool present to resume, and this array defines what Claude and the code can use until the turn ends.

**4. Correct ID on results.** For a `tool_use` block with `id` `toolu_def456`, the `tool_result` must have `tool_use_id` `toolu_def456`, not the `server_tool_use` ID `srvtoolu_abc123`.

**5. Completion parsing.** Supply a response with `stop_reason: "end_turn"`. The client should find a `code_execution_tool_result` block, match its `tool_use_id` to `srvtoolu_abc123`, read `stdout`, `stderr`, `return_code` and `content` from the nested `code_execution_result`, and display the `text` block that comes after it.